An issuer URL that differs even slightly from the one registered through Workload Identity Federation doesn't meet the Claude Platform OAuth (beta) rules for the JWT that authenticates an app. The same goes for an expiry set further past the issue time than the issuer's maximum lifetime allows, which is 1 hour unless configured otherwise. These values live in `iss`, `exp` and `iat`. Together with `sub` and `aud`, they are the five required claims of a client assertion.